**Any starter code for a commerce agent on Claude?**

Anthropic provides a repository called `anthropics/commerce-agents`, which it presented in its September 2, 2026 commerce agents guide as a blueprint for building commerce agents on Claude. A commerce agent, in that guide's definition, simplifies buying and selling across an online catalog.

According to Anthropic, the repository contains the harnesses, patterns and guardrails that an engineering team needs to get a commerce agent running in days. It includes reference implementations of two agents, a shopping agent and a merchant agent, for retail, travel, telecom and ticketing platforms.